A private equity associate studying a food producer asks how many days customers take to pay, how long stock sits, and how long the company takes to pay suppliers. The model-builder plugin in Anthropic's anthropics/financial-services repository has a 3-statement-model skill whose formula reference defines these measures:

```
DSO = (AR / Revenue) × 365
DIO = (Inventory / COGS) × 365
DPO = (AP / COGS) × 365

Net Working Capital = AR + Inventory - AP
ΔWC = Current NWC - Prior NWC
```

DSO divides accounts receivable (AR) by revenue, while DIO and DPO divide inventory and accounts payable (AP) by cost of goods sold (COGS). All three multiply by 365. Net working capital (NWC) adds receivables and inventory and subtracts payables, and ΔWC is the current figure less the prior one. With AR of 100 on revenue of 730, DSO is 50 days. Adding inventory of 80 and payables of 60 gives NWC of 120.